**Which usage counts could fall, and which could go either way?**

Two distinct-user counts for connectors carried a one-directional warning on November 20, 2026: they could be lower, because some people in chats already switched to the new session rule could be left out. For the remaining counts across the skill, plugin, and connector usage endpoints, the warning covered both higher and lower values. The two fields were `managed_auth_distinct_user_count` and `individual_auth_distinct_user_count`, from the Claude Enterprise Analytics API's Get Connector Usage endpoint. Their undercount was largely fixed for most organizations as of November 23, 2026.